**Migration note: moving from the `ant` CLI worker to the Python SDK worker**

A team running a self-hosted sandbox for Claude Managed Agents (beta, header `managed-agents-2026-04-01`) started with the `ant` CLI worker. It now wants the worker to execute a custom tool, which is a tool implemented in the team's own code. The CLI worker offers no means of registering such an implementation, so among the prebuilt workers the SDK worker is the one to use. A team that uses the sandbox-per-session pattern runs that SDK worker inside the sandbox.

The replacement is `EnvironmentWorker`, which exists only in the Python, TypeScript and Go SDKs. It takes a factory, named `tools` (`ToolsFunc` in Go), that returns the custom tool together with the built-in toolset. In Python:

```python
import asyncio
import os
from anthropic import AsyncAnthropic, beta_async_tool
from anthropic.lib.environments import EnvironmentWorker
from anthropic.lib.tools.agent_toolset import beta_agent_toolset_20260401


@beta_async_tool
async def get_order_status(order_id: str) -> str:
    """Look up an order in the internal fulfillment system by order ID."""
    return f"Order {order_id}: shipped"


async def main() -> None:
    environment_key = os.environ["ANTHROPIC_ENVIRONMENT_KEY"]
    environment_id = os.environ["ANTHROPIC_ENVIRONMENT_ID"]
    async with AsyncAnthropic(auth_token=environment_key) as client:
        await EnvironmentWorker(
            client,
            environment_id=environment_id,
            environment_key=environment_key,
            workdir="/workspace",
            tools=lambda env: [*beta_agent_toolset_20260401(env), get_order_status],
        ).run()


asyncio.run(main())
```

The `@beta_async_tool` decorator turns the async function into a tool the worker can run. The environment key appears twice: as the client's `auth_token` and as the worker's `environment_key`.

Two tasks remain outside this file. Create `/workspace` first, because the directory given as `workdir` has to exist by the time the worker starts. Also add a `custom` entry named `get_order_status` to the agent's `tools`.